**Q: If I put a compiled GPL v3 program on a download page, how do I have to offer the source?**

Section 6(d) of the GNU General Public License v3.0 covers this case. The THIRD_PARTY_NOTICES.md file of the anthropics/skills GitHub repository reproduces that license for FFmpeg 7.0.2. You may convey object code by offering access from a designated place, "gratis or for a charge", as long as you offer equivalent access to the Corresponding Source in the same way, through the same place, at no further charge. Corresponding Source means all the source code needed to generate, install, run (for an executable) and modify the work. You need not require recipients to copy the source along with the object code.